Mergify is a plugin listed in the Claude marketplace, and the company Mergify is named as its maker. The plugin supplies skills for the Mergify CLI, the command-line interface for Mergify. With those skills in place, Mergify can be managed directly from the terminal. The marketplace listing sums the plugin up as "Mergify CLI: manage merge queues, stacked PRs, Test Insights, merge protections, and config from the terminal."